**I want a test prompt that proves my Claude agent's error path works. Any known scenario with an expected result?**

Anthropic's Python calendar agent on `claude-opus-5-6` has one. The `create_calendar_event` tool raises "Too many attendees (max 10)" when the invite list exceeds 10, and the user asks for a one-hour all-hands on Monday, March 30, 2026 at 10am with 15 invitees. The loop returns that error text in a `tool_result` marked `is_error: true`. The expected reply states the limit and offers two ways forward, splitting the meeting or picking 10 people:

```text
I tried to schedule the all-hands but the calendar only allows 10 attendees per event. I can split this into two sessions, or you can let me know which 10 people to prioritize.
```